**Q: Can the browser tools in the Claude Messages API double-click something while holding down a key, say Ctrl and Shift together?**

They can, through the `double_click` tool, which performs a double left-click at a viewport coordinate or on an element by reference. Its input type, `BrowserDoubleClickInput`, has three fields:

- `target`, a `BrowserClickTarget`, is either a viewport coordinate or an element reference.
- `modifiers` is an optional key chord held for the duration of the action, such as "shift", "ctrl+shift" or "cmd+alt".
- `tab_id` is optional and defaults to the active tab when omitted.

This input double-clicks an element in the active tab with Ctrl and Shift held:

```json
{
  "target": { "type": "ref", "ref": "ref_7" },
  "modifiers": "ctrl+shift"
}
```